A concert-listing aggregator publishes whatever its research function hands back. Once in a while, a city's page goes live unfinished, even though the function already retries interrupted searches up to five times.

The cap explains it. With server tools such as web search, the Claude Messages API can return `stop_reason` `pause_turn`, meaning the server-side loop reached its iteration limit. A retry loop written as `for _ in range(max_requests)` with `max_requests=5` exits early when a response isn't paused. If every request pauses, it falls out of the loop and returns the last response, which still has `pause_turn`.

The caller should therefore check the result before publishing. In Python:

```python
if response.stop_reason == "pause_turn":
    print("Still paused after max_requests requests")
```

This style of loop resends the paused content; a request that enables Resumable Messages (beta) continues with its resumption token instead.